**Four parallel Haiku extractions: how do I tell them apart once merged?**

I'm running several PDFs through sub-agents and concatenating the text. How does Anthropic's example keep track of which is which?

**Answer:** The Claude Cookbook recipe "Using Haiku as a sub-agent" wraps every Claude Haiku 5.5 report in an XML tag that names its quarter. In this Python loop, each `info` pairs the report text with the PDF path, and the label comes from the file name:

```python
for info in extracted_info_list:
    extracted_info += (
        '<info quarter="' + info[1].split("/")[-1].split("_")[1] + '">' + info[0] + "</info>\n"
    )
```

For `FY23_Q4_Consolidated_Financial_Statements.pdf` the label is `Q4`. The combined sample text opens with `<info quarter="Q4">…</info>`, followed by `<info quarter="Q3">…</info>`.